Before her team writes any code, an IT operations lead wants a checklist of what must already be in place to copy Zoom meeting recordings into their own storage automatically.

The Recording Download Pipeline use case in the partner-built Zoom plugin (repository anthropics/knowledge-work-plugins) gives four prerequisites. Cloud recording has to be enabled, since the pipeline works on cloud recordings. A webhook endpoint is needed, meaning a URL on the team's server that can receive Zoom's recording events. There must be a storage bucket to receive the files, whether on S3, GCS, Azure or a similar service. Finally, the app needs the `recording:read` scope. With these four items confirmed, the team can build the handler that listens for `recording.completed`, downloads the files through the API and uploads them to the bucket.